The find-examples skill ships with the Glean plugin for Claude and looks across internal repositories for usage examples of an API, library or code pattern. Its intended moment is before implementing something new, when a developer wants to see how other teams use an internal API, library or pattern.